**Which tools does the commerce-agents shopping agent get from the storefront server on Managed Agents?**

Anthropic's commerce-agents shopping agent, hosted on Managed Agents (beta), has 13 storefront tools. They come from the MCP server named `storefront`, which the business hosts on its own infrastructure. Grouped by what their names refer to, they are:

- Products: `search_products`, `get_product_details`
- Cart: `get_cart`, `add_to_cart`, `update_cart_item`, `remove_from_cart`
- Preferences and memory: `get_preferences`, `save_memory`, `recall_memories`
- Orders: `get_orders`, `get_order_status`
- Policies and fulfillment: `search_policies`, `get_fulfillment_options`

These 13 are separate from the agent's 7 presentation tools, which are custom tools that the host app executes.